**`middle_click` (Claude Messages API browser toolset)**

`middle_click` is a tool in the browser toolset of the Claude Messages API. It performs a middle-click in one of two places: at a coordinate in the browser viewport, or on a page element identified by reference. The input type is `BrowserMiddleClickInput`, and a call to the tool is represented by a `BrowserMiddleClickToolUseBlock`, three of whose fields are shown here:

```
BrowserMiddleClickToolUseBlock
  input: BrowserMiddleClickInput
  name: "middle_click"
  toolset_name: "browser"
```